Billing on the Claude API reflects only the content that a developer supplies. A count from the `messages/count_tokens` endpoint can nonetheless contain more than that content, since Anthropic may add tokens automatically for system optimizations. When using token counting to anticipate costs, keep in mind that this part of the total, known as system-added tokens, carries no charge.